**Q: When launch-your-agent needs my Anthropic API key, I just paste it into the chat, right?**

No, the key never goes into the chat. Anthropic's launch-your-agent skill for Claude Code tells Claude to check the shell environment first, and if the key is already set there, it skips the request entirely. Otherwise Claude pre-creates the file `my-agent/.env` with `chmod 600` permissions and gives you its absolute path, and you paste the key into that file yourself. While you do that, Claude keeps staging the Claude Managed Agents launch and explaining what it is doing.